Hana's genealogy research app, built on the Claude API, needs ready-made tools for an unusual kind of record lookup. She scrolled through the short list of example providers in Anthropic's documentation on remote MCP servers, which are third-party servers offering tools remotely through the MCP protocol, and reached the bottom without finding a fit.

A much larger collection exists on GitHub. The repository modelcontextprotocol/servers, at https://github.com/modelcontextprotocol/servers, is where developers can find hundreds more MCP servers beyond those examples. Hana can browse it for something close to her need. If she picks a remote MCP server, she connects it with the Anthropic MCP connector API by reviewing its documentation, getting the necessary authentication credentials, and following the provider's instructions. She should first review its security practices and terms, and go ahead only if she trusts it.